**Q: I'm new to Claude Code. My repo has an `AGENTS.md` in a subfolder, and I `@`-mentioned a file from that folder in my prompt. The folder's instructions didn't seem to come along. Why?**

The agents-md mod, the built-in plugin that loads `AGENTS.md`, attaches a subdirectory's nested `AGENTS.md` only when a text `Read` happens under that directory. An `@`-mention in the prompt does not trigger it. The engine's own handling of a nested `CLAUDE.md` is broader: it also attaches that file for a file `@`-mentioned in the prompt, for the file or selection open in the IDE, and for notebook, image and PDF results from the `Read` tool. This gap applies in both modes that load `AGENTS.md`, `claude-md-or-agents-md` (the default) and `claude-md-and-agents-md`.